An @-mention instantly wakes Claude in a Slack channel where it has gone to sleep. Sleep comes after Claude concludes again and again, message after message, that it has nothing to add there. More broadly, its attention is uneven: a few channels are followed closely, and the rest get less attention until someone tags it in. Anthropic described this behavior for Claude Tag on August 13, 2026.